# Two pairs of Zoom concepts that integrations confuse

The "REST API 5-Minute Preflight Runbook" in the partner-built Zoom plugin (part of Anthropic's knowledge-work-plugins repository on GitHub) separates two pairs of things that are easy to mix up. One pair is about identifiers and the other is about integration surfaces.

## Meeting ID and Meeting UUID

| | Meeting ID | Meeting UUID |
|---|---|---|
| Form | Numeric | May contain `/` or `+` |
| Used for | Many standard meeting operations | Some past-instance, recording and report operations |

The qualifiers "many" and "some" are the runbook's own, so the table is a rule of thumb and does not assign every endpoint. On encoding, the runbook states a condition: if the endpoint's documentation mentions a UUID and the value contains `/` or `+`, it must be URL-encoded carefully. Double-encoding is applied to the UUID where needed.

Getting this pair wrong produces a recognizable symptom. A resource appears to exist in the Zoom UI, but the API says it is not found. According to the runbook, a mismatch of ID type or of encoding is a top cause of that result.

## REST API and the SDKs

| | Role according to the runbook |
|---|---|
| REST API | Creates and manages Zoom resources |
| Meeting SDK | Separate integration surface |
| Video SDK | Separate integration surface |

The practical trap is `join_url`. The REST value of that name is a link for a browser. The runbook warns that it is not a Meeting SDK join payload, so a developer building on the Meeting SDK should not treat it as one.